**Shell command review in Manual mode depends on the gateway**

In a third-party (3P) Claude Desktop deployment, the review of shell commands in Manual mode depends on how the organization's LLM gateway behaves, and so does Auto mode itself. Both trace back to one gateway requirement, which is to pass the Auto mode review through. An organization whose users stay in Manual mode therefore still has a reason to verify this requirement on its gateway.